A logistics startup runs a shipment-labeling feature through Claude Platform on AWS. The feature is classified as a non-promptable offering, and the startup wants to extend enterprise safeguards to the carriers that use it. A developer has a setup script ready and plans to copy the profile layout from a colleague's direct Claude Platform deployment.

The script should wait. When a non-promptable offering runs on a cloud platform, the company should ask its account team which Enterprise Frontier Safeguards (EFS) requirements apply, and should ask before creating any user profiles. Claude Platform on AWS counts as a cloud platform for this rule.

The rule that lets one user profile marked as non-promptable cover many end customers (the company's own customers, here the carriers) is stated for Claude Platform. The developer therefore contacts the account team first, learns which requirements apply, and creates user profiles afterward.